Chat tags in Claude Enterprise, which attach a code such as a cost code to a chat, have several gaps. Some background work is not tagged, and organization and personal data exports may not include chat tags yet. If a tag can't be checked in time, the message still sends without it, and that usage can't be tagged later. Part of each Research run's cost is also untagged, though the chat's own messages still count under its project or tags.